**Q: Everyone says "agent" these days. With the Claude API, isn't that just a chatbot where I reply after each message?**

No, the difference is that there is no human in the middle. An agent built on the Claude API is an autonomous version of Claude that runs both sides of the messaging loop. It receives a task, picks a tool and executes code in a loop until Claude decides the task is done.

The turns still alternate like a conversation. The user kicks things off, the agent calls a tool, the tool returns a result, and the agent carries on until it has an answer. A short way to remember it is that an agent is Claude in a loop: observe, decide, act, repeat.